**What's a practical test for the sign-in restriction and the monitoring setting in our Claude Desktop policy? We're prepping local Cowork for the HIPAA configuration on Enterprise.**

Start by quitting and reopening Claude Desktop on a managed macOS or Windows computer, since policy keys apply at startup.

To test `forceLoginOrgUUID`, the key that restricts sign-in to your organization, sign in with an account that isn't in the organization. Claude Desktop should show "This account is not approved by your enterprise admin".

To test `otlpContentCapture`, which Anthropic's sample for Cowork (local mode) sets to `[]`, run a Cowork task and read the events that your Cowork monitoring collector receives. That collector is the OpenTelemetry collector your organization set up. The events should contain no prompt text, model responses or tool inputs.